Two `send_email` calls requested by Claude in the same turn can reach their permission check at the same moment, because the Go SDK's beta tool runner (`BetaToolRunner`) for the Claude API runs one turn's handlers concurrently. Whatever function decides yes or no must be safe when invoked in parallel. It must also sit before the code that sends the message, inside the handler itself, since the surrounding loop cannot stop a call. A check with that position and that property is the approval gate.